**Our Zoom Contact Center integration isn't receiving some events. I'm guessing that means a bad `apiKey`, doesn't it?**

The Contact Center Web preflight runbook points to the listener instead. That runbook is a checklist in the partner-built Zoom plugin in Anthropic's knowledge-work-plugins repository, and its fast decision tree says: "Events missing -> listener registered too late or detached unexpectedly." An invalid `entryId` or `apiKey` appears on a different branch, the one for a UI that does not open. For missing events, check when the listener is registered and whether it has been detached. The runbook's lifecycle order has listeners and delegates registered before actions.